A quality engineer at a fastener plant learns that one suspect lot went out to two different buyers. The sample bolt on his desk also has two problems, a damaged thread and a short shank. He needs to know how many documents this becomes.

The `ncr-writeup` skill in the Claude for Manufacturing plugin answers the two questions in opposite ways. When parts shipped to multiple customers, it produces separate containment and a separate notification for each customer, and it never merges them. Each notification is a draft that a person reviews and sends. When one part carries multiple defects, the skill writes one nonconformance report (NCR) with multiple findings rather than several NCRs. The exception is a customer whose template requires otherwise, in which case the customer's template governs.